A nonprofit's fundraising officer has to send a donor letter to her director for approval, and the director always asks why certain wording was chosen. She needs reasons to go along with the draft.

The final step of the brand-voice-enforcement skill's workflow, in Tribe AI's Brand Voice plugin for Claude Cowork, is called "Validate and Explain". After generating content, the skill has Claude do four things:

- Briefly highlight which brand guidelines were applied.
- Explain the key voice and tone decisions, where voice is the constant brand personality and tone is what adapts to content type and audience.
- Note any areas where the guidelines were adapted for context.
- Offer to refine the content based on feedback.

The officer can pass the explanation to her director, who can see where the letter followed the guidelines and where it adapted them. The director's comments then become feedback for the refinement.